**Q: If I delete a memory, its edit history goes away with it, right?**

It doesn't. In Claude Managed Agents memory stores (beta), each change to a memory is recorded as an immutable memory version with a `memver_...` ID, and those versions are owned by the store, not by the memory they describe. Removing the memory leaves its versions in place, so deleted memories remain part of the audit trail. With the Python SDK you can still read such a version while it is retained:

```python
version = client.beta.memory_stores.memory_versions.retrieve(
    version_id,
    memory_store_id=store.id,
)
print(version.content)
```

Retention is limited: a version is kept for 30 days after it's written and might be deleted after that.